Two errors to watch for when building a Zoom meeting integration involve the join flow and platform constraints. Resource-management APIs can get mixed into the core join flow without any reason for being there, and the SDK constraints specific to a platform can be skipped until it is too late. Both appear on the common-mistakes list of the `/build-zoom-meeting-app` skill, a slash workflow in the Zoom plugin for Claude published in the GitHub repository anthropics/knowledge-work-plugins.